**How can I tell why the Claude Meetings assistant dropped out of a call?**

Query the compliance activity feed with `GET /v1/compliance/activities` and look for a `meeting_assistant_updated` activity whose `action` is `ended`. That record's `leave_cause` field explains why the assistant left the meeting. It takes one of nine values: `asked_to_leave`, `meeting_ended`, `meeting_idle`, `notice_not_posted`, `participants_not_verified`, `removed_by_host`, `service_ended`, `stop_requested` or `unspecified`.

Only `ended` records have `leave_cause` set. On a `meeting_assistant_updated` activity with another action, such as `joined` or `paused`, expect no value there. If the assistant never got into the call, the action is `join_failed` and the explanation is in a different field, `join_failure_reason`.